**New to Claude Code. If I open several sessions in the same project directory, do they share a prompt cache? What about one I start later, after committing?**

Sessions running in parallel in the same directory can share. They build matching prefixes (the start of each request, which the cache matches exactly), so they can read each other's cache.

Sequential sessions have an extra condition. Claude Code takes a git status snapshot at startup, and each conversation carries the branch and recent commits from it. A later session shares the prefix only when its snapshot matches the earlier one. If you committed or switched branches in between so that the snapshot differs, the prefix isn't shared. Cached prefixes also expire after a period of inactivity.